`reply.tool_uses()` iterates over the tool calls in a Claude API reply when using the Anthropic Rust SDK (beta). For each call, `parse_input()` returns the input as the tool's Rust type and `call.result()` builds the result for that call. Since parsing can fail, the results are collected into an `anthropic::Result<Vec<_>>`.

```rust
let results = reply
    .tool_uses()
    .map(|call| {
        let GetWeather { city } = call.parse_input()?;
        Ok(call.result(format!("It's sunny in {city}")))
    })
    .collect::<anthropic::Result<Vec<_>>>()?;
```